The `/regulatory-legal:customize` skill in Anthropic's claude-for-legal repository has Claude display a customizable map of the user's regulatory profile after reading the config. The map lists the profile's contents in groups and gives a one-line summary of each current value. There are nine groups: Company / who you are, Regulators we watch, Policy library, Materiality threshold, Gap response process, Feed configuration, People, Workflow and Integrations.